**Q: I'm fairly new to this. My admin says I've been assigned an LSVP use case. Do I need to pick it every time I start a chat in Claude?**

That depends on how many you have. LSVP is the Life Sciences Verification Program, and its access carried over when Claude Science moved from the standalone app into Claude. If your admin has assigned you one approved use case, it applies in Claude chats. If you have more than one, you choose a use case for each chat. High-risk use cases count toward that total, so one High-risk use case plus one other means you have more than one. Ask your admin if you're not sure which use cases you hold.